On a ferry with patchy connectivity, a Java service that drafts onboard announcements with the Claude API crashed mid-crossing. The code had compiled cleanly with no try block around the call, so its author assumed that nothing could be thrown.

When a request fails, the Anthropic Java SDK throws a subclass of `AnthropicException`. Causes include a connection failure, as on the ferry, and an error response from the API. These exceptions are unchecked, which is why the compiler never asked for a handler. The developer has to add one deliberately, and catching the parent class covers both causes:

```java
try {
    Message message = client.messages().create(params);
    show(message);
} catch (AnthropicException e) {
    showStoredAnnouncement();
}
```

Here `show` and `showStoredAnnouncement` are the service's own methods. If error responses need separate handling, their exceptions all extend `AnthropicServiceException`.